**Q: Entra and RBAC aren't my strong suit. Can an agent handle the Azure key setup for Claude so I'm not typing every step?**

Claude Code can set up a customer-managed encryption key (CMEK) with Azure Key Vault for you. Give it this prompt:

```text
/claude-api help me configure a customer-managed encryption key with Azure Key Vault
```

The prerequisites still apply. CMEK must be turned on for your organization, the Compliance API must be on, and Anthropic must have approved you for Access Transparency. You also need the right Claude role (Organization Admin on Claude Platform, Owner or Primary Owner on Claude Enterprise), plus Azure rights to create keys, assign RBAC roles on the vault, and create service principals.